**Annotated request log: six extended thinking calls, read line by line**

The entries below are Claude API requests to Claude Haiku 4.5 with extended thinking, the deprecated mode that sets a thinking budget in `budget_tokens`. Interleaving means thinking between tool calls, which Claude Haiku 4.5 does with the `interleaved-thinking-2025-05-14` beta.

| # | `budget_tokens` | `max_tokens` | Detail | Result |
| --- | --- | --- | --- | --- |
| 1 | 900 | 6,000 | None | 400 error |
| 2 | 6,000 | 6,000 | No interleaving | 400 error |
| 3 | 9,000 | 6,000 | Interleaving | Accepted |
| 4 | 2,000 | 0 | Cache pre-warming attempt | 400 error |
| 5 | 2,000 | 6,000 | Final assistant turn has no leading thinking block | Served, thinking off |
| 6 | 2,000 | 6,000 | `tool_choice` is `auto` | Accepted |

Entry 1 falls under the 1,024-token minimum. In entry 2 the budget matches `max_tokens`, and without interleaving it must be strictly smaller. Entry 3 passes because an interleaved budget is shared among all thinking blocks of one assistant turn. Its upper bound is the model's context window, and going past that would bring a 400 error. Entry 4 fails because `max_tokens: 0` is rejected, which rules out pre-warming.

Entry 5 deserves attention since it looks like a success. The request's last assistant turn has to begin with a thinking block, and when it doesn't, the API answers without thinking. A prefilled response has the same outcome on models that accept prefill. Apart from these two cases, Claude thinks at the start of every assistant turn.

Entry 6 uses one of the two permitted `tool_choice` values, the other being `none`. The general rules for thinking with tool use also apply, and `temperature`, `top_p` and `top_k` are limited whenever thinking is on.